The Long-Horizon Coding Agent Demo, an archived Anthropic repository built for AWS re:Invent 2025, lists six optional environment variables, none of them secret:

| Variable | Purpose |
|---|---|
| `DEFAULT_MODEL` | Model ID override |
| `PUSH_INTERVAL_SECONDS` | How often to push commits (default: 300) |
| `SCREENSHOT_INTERVAL_SECONDS` | Screenshot capture interval |
| `SESSION_DURATION_HOURS` | Maximum session length |
| `CLAUDE_CODE_ENABLE_TELEMETRY` | Set to `1` for OTEL (OpenTelemetry) telemetry |
| `AGENT_OBSERVABILITY_ENABLED` | Set to `true` for AgentCore observability |

AgentCore refers to AWS Bedrock AgentCore, the container runtime on which the agent runs.